**A hand-built message gets rejected**

Oksana maintains an older recipe-planning server that asks the connected app's language model to draft shopping lists. One message she builds by hand carries a `"system"` role, and she is unsure whether the body must always be a list.

Her server uses Sampling, the Model Context Protocol (MCP) feature that lets a server request a model generation through the client. Every sampling message must have a `role` of `"user"` or `"assistant"`, so `"system"` is invalid there. The message also needs a `content` field, which holds either one content block or an array of blocks:

```json
{
  "role": "user",
  "content": { "type": "text", "text": "Draft a shopping list" }
}
```

Sampling is deprecated as of protocol version `2026-07-28`. New implementations should not adopt it, and existing ones like Oksana's should migrate to integrating directly with LLM provider APIs.